A genealogy research service wrote a script to push files back into each session by hand after its next upgrade. The service had dropped to release 0.16.x of self-hosted Claude Managed Agents on Docker Compose, and its sessions' family-tree files went missing from `/workspace`.

Most sessions don't need that script. Releases 0.16.x and earlier don't mount session volumes, the on-disk storage for session files, but the volumes remain. Upgrading again puts the files back in `/workspace` in the state they had before the rollback. Files created while on the old release last only until their sandbox stops, so they aren't part of what returns.

Three kinds of session are excluded: those that were archived, deleted or lost in a database restore. The upgrade deletes their volumes, even when idle cleanup (timed deletion of idle sessions' files) is off, so the service copies those volumes before upgrading.